**"No available IDEs detected" on WSL2 (Claude Code with JetBrains IDEs)**

"No available IDEs detected" is the message Claude Code shows when it finds no IDE to connect to. When Claude Code runs inside WSL2 (version 2 of Windows Subsystem for Linux) and the JetBrains IDE runs on the Windows host, the message usually has one of two causes. Either WSL2's NAT networking or Windows Firewall is blocking the connection between the WSL2 environment and the IDE. WSL1 isn't affected, because it uses the host's network directly.